A nightly job at a publishing house submits many Claude requests together for bulk processing. After upgrading the Anthropic Python SDK from 0.x to v1, Arjun ran the job, saw no exception, and concluded that it was free of deprecated settings. His single-request code, meanwhile, had crashed at once on the same settings.

Batch creation behaves differently. The deprecated parameters `temperature`, `top_p`, `top_k` and `output_format` are also gone from the per-request `params` of `messages.batches.create()`, but there only a type checker flags the key, and the SDK still forwards it at runtime. A clean run therefore does not show that the keys are absent.

Arjun runs `pyright` or `mypy` to find them. He deletes the sampling keys, which current models do not use, and replaces `output_format` with `output_config={"format": {...}}`. A request pinned to an older model that still honours sampling may keep its key in `params`.